# Reference: who sent a flagged message, by platform

A message read in the Safety Cases API (beta, part of the Compliance API) returns a flagged message from a Safety Case, a case Anthropic sends your organization to investigate. Its `actor` field holds the recorded sender. There is never more than one, and `actor` is `null` if Anthropic recorded none. The shape of `actor` depends on the platform.

**Claude Platform**

| Sender | `actor` type | Fields |
| --- | --- | --- |
| Personal key or a user's sign-in | `user_actor` | `user_id`, `email_address` |
| Workspace key | `api_actor` | `api_key_id` |
| Service account | `service_account_actor` | `service_account_id` |

A `user_actor` points to an account, which is not the same as the person who wrote the prompt. Organizations without a parent organization always see `email_address` as `null`, and other organizations can see `null` there as well.

**Claude Platform on AWS**

The sender is a `federated_actor` that names the AWS caller. `provider.signed_principal` contains the ARN of the IAM principal, and AWS signs it. `subject` contains the caller's identifier. When that identifier is a role session's ARN, the session name might have been picked by the caller.

**Claude Models on Google Cloud (Anthropic managed)**

Here too the sender is a `federated_actor`, this time naming the Google Cloud caller. The caller's identifier is in `subject`, and the project's number is in `provider.project_number`.

**Reaching a person**

On all three platforms, the way to find who wrote the prompt is to look the message up in your own logs of message IDs.